Whenever Claude gives a poor answer, a freelance Python developer copies it into a text file named bad_answers.txt. The file has grown for weeks, and nobody but him has ever seen it. He would like the company behind Claude to know which replies missed the mark.

The thumbs down button does that job. Pressing it on a particular response lets Anthropic know that the response was unhelpful. It suits his cases well, since Claude can occasionally produce incorrect or misleading responses, a behavior called hallucination, and the button points at the specific reply that went wrong. Instead of pasting the next faulty answer into his private file, he presses thumbs down on that response. When he has broader thoughts or suggestions, perhaps a pattern he noticed across his collection, he can write to Anthropic at feedback@anthropic.com.